The Braze connector for Claude lists three event tools, plus one tool for custom attributes and one for a DAU data series:

```
get_events
get_events_list
get_events_data_series
get_custom_attributes
get_dau_data_series
```

Events are one of the 16 categories of Braze tools that the connector covers. Note that `get_events` and `get_events_list` are separate entries on its marketplace listing.